**Explaining a tool's purpose and inputs from Java code**

Field names alone say little: a parameter called `location` doesn't reveal whether it expects a city, a state or both. When the Anthropic Java SDK generates a tool's JSON schema from a class (through `addTool()` on the beta `MessageCreateParams` builder), annotations fill that gap. Detailed text about one parameter is attached with `@JsonPropertyDescription`. Text on when and how the tool as a whole should be used belongs on the class, in `@JsonClassDescription`.

```java
@JsonClassDescription("Get the weather in a given location")
static class GetWeather {

    @JsonPropertyDescription("The city and state, e.g. San Francisco, CA")
    public String location;
}
```